**Finding out which memory stores exist**

An application that needs to see its memory stores on the Claude API sends a GET request to the path `/v1/memory_stores`. This capability is in beta, and the example calls pass the value `agent-memory-2026-07-22` in the `anthropic-beta` header. What comes back is one page of stores plus a value for fetching the following page. The operation is named List Memory Stores.